Drawing a sequence chart for a golf course's tee-time assistant, a developer labels one arrow "pod sends its token to Claude" and suspects a step is missing. The assistant runs on Azure Kubernetes Service (AKS) and should reach the Claude API through the company's Microsoft Entra tenant.

With Entra Workload Identity, the chart needs two arrows. Kubernetes projects a service account token into the file named by `AZURE_FEDERATED_TOKEN_FILE`. The cluster's OIDC issuer signed that token, so it is not an Entra token.

1. The pod presents the projected token to `https://login.microsoftonline.com/<TENANT_ID>/oauth2/v2.0/token` as a federated `client_credentials` assertion and receives an Entra access token.
2. The Entra access token is exchanged at Anthropic's `POST /v1/oauth/token` for a short-lived `sk-ant-oat01-...` access token, which authenticates calls to Claude.

Presenting the projected token directly to Anthropic is a different setup, in which the cluster's OIDC issuer is registered in place of the Entra tenant.